`latest_version` is the newest-version pointer that the Claude Skills API returns for an Agent Skill when the request carries the `skills-2025-10-02` beta header. Its value is an epoch-microsecond string, for example `"1759178010641129"`. Requests without the header get `latest_version_id` in its place, holding a version ID such as `"skver_01AbCdEfGhIjKlMnOpQrStUv"`. Without the header you can also resolve the newest version in one call with `GET /v1/skills/{skill_id}/versions/latest`.